**Q: In a Sentry event's stack trace, the first frame is where it crashed, right?**

No, the crash site is the last frame. The sentry-api skill's reference in Anthropic's claude-tag-plugins repository says frames are ordered outermost to innermost, so the crash site is `frames[-1]`.

The frames sit inside the event's `entries[]`, a list of typed sections. The exception section has this shape:

```json
{"type": "exception", "data": {"values": [
  {"type": "ValueError", "value": "...", "module": "...",
   "stacktrace": {"frames": [{"filename","function","lineNo","colNo","context","vars","inApp"}, ...]}}
]}}
```

Find the entry whose `type` is `"exception"`, then look in `data.values`. Each value carries `type`, `value`, `module` and `stacktrace.frames`, and each frame has `filename`, `function`, `lineNo`, `colNo`, `context`, `vars` and `inApp`.